The child issues section and the sub-tasks section of Canopy's issue detail panel depend on the issue's type, according to the Canopy build plan in Anthropic's archived repository anthropics/riv2025-long-horizon-coding-agent-demo. In this JIRA-like app, an Epic gets the child issues section: a list of linked stories, tasks and bugs, a progress bar, and a "Link issue" button. Stories, Tasks and Bugs get the sub-tasks section instead, which is an inline list with a checkbox to complete each sub-task and an "Add sub-task" input.